Users of a market research dashboard stare at a spinner while an agent writes its report, then the whole message appears at once. The dashboard is built on Claude Managed Agents and reads the session event stream, where it waits for the finished `agent.message` event.

Event deltas close that gap. They preview an agent message's text while it is being generated. The feature is opt-in: the developer adds the `event_deltas[]` query parameter when opening the stream at this endpoint:

```
GET /v1/sessions/{session_id}/events/stream
```

With the parameter in place, the stream carries two preview event types, `event_start` and `event_delta`, ahead of the complete `agent.message` event. The dashboard can display the preview text as those events come in and then show the full message when `agent.message` arrives. Session event streams have supported event deltas since June 30, 2026.